SDK retries affect how a Claude Plugins API upload error should be read. By default, the Claude SDK and the `ant` CLI resend a failed request themselves, so one call can send the upload up to three times. Only the last response reaches your code. An earlier attempt might have stored the files even if that last response normally means nothing was stored. For a final `429`, or a final `409` with no `error_code`, find out whether the upload was stored before sending it again.